IT teams on the Enterprise plan may want to restrict the folders that members connect to Claude, disable user-added local MCP servers and extensions, make members sign in to the organization, or switch off computer use. For managed computers, all four controls come from the device policy for the Claude desktop app. It applies to the new unified Claude experience (Chat and Cowork unified) and is delivered through the organization's device management (MDM) tool.